# Decision guide: managing a growing conversation on the Claude API

Compaction replaces older turns with a summary. The questions below sort out which approach suits an application, or whether it needs a summary at all.

**1. Is the goal to remove old tool results or old thinking blocks by rule?**
Use context editing. It clears that content instead of summarizing it, so compaction is the wrong tool for this goal.

**2. Does the application use message threads?**
Compaction on demand is not available with threads, so remove it from the candidates.

**3. Does any of these describe the application?**
- It needs to control when compaction occurs.
- It cannot pause while a summary is being written.
- It must keep recent turns along with their thinking.

Any one of them points to compaction on demand, in which the application requests the summary from the API itself.

**4. Should the API handle context within ordinary requests?**
That preference points to compaction at a token threshold, which fires when input tokens reach a trigger that the developer sets.

**5. Is there already a working summarizer that replaces the whole history with its summary?**
Keeping it is a valid choice. It runs in application code, so it requires neither a beta header nor a parameter. The developer owns three pieces: the summarization call, the prompt for that call, and the history rewrite. The summary goes back to Claude as a message that the developer constructs.

**If nothing above settles it**
Default to compaction on demand where it is available, since it handles more common use cases than the threshold kind. Both server-side kinds are in beta, and each is enabled by its own beta header, so confirm platform support separately for the one selected.